**What to check first when EFS on Bedrock will cover Claude Opus 5.6**

*Planning the order of work for Enterprise Frontier Safeguards on Amazon Bedrock. Model is Claude Opus 5.6. Bucket first?*

Start one step earlier, by checking how data retention works for Claude Opus 5.6 on Bedrock. The result decides whether this model needs an Amazon S3 bucket. If AWS confirms that zero data retention is on for Claude Opus 5.6, you can go without a bucket for it. Lacking that confirmation, the exception doesn't apply, and Enterprise Frontier Safeguards (EFS), in beta on Bedrock, is live only once your own bucket is connected. The exception concerns Claude Opus 5.6 specifically, so ask AWS before running any other model without a bucket.